Kenji, a freelance assistant to a travel vlogger, is writing handover notes before his holiday. His colleague will take over the channel reporting in Claude, and Kenji wants to write down exactly which piece links Claude to the analytics service and what address it points to.

The vlogger uses Windsor.ai for YouTube & Video, a read-only plugin made by Windsor.ai that brings YouTube channel analytics into Claude through Windsor.ai. Among the items listed under "What's included" is a connector, the part that makes the link to Windsor.ai. Its name is Windsor Video, and it connects to:

```
mcp.windsor.ai
```

Kenji's note can therefore record the connector name, Windsor Video, and the address mcp.windsor.ai. He can add that the plugin also includes video-get-started, video-insights, video-analyst and the /channel-report and /competitor-channels commands.